An engineer at an online school has a shared folder for course reports: two how-to write-ups, a few Python utilities, the gradebook's database schema and a report template. He wants Claude to work from all of it and isn't sure such mixed material fits one package.

An Agent Skill on Claude Platform is a directory with a main `SKILL.md` file, and it can bundle three kinds of additional material. Instructions are extra Markdown files, such as `FORMS.md` or `REFERENCE.md`, with specialized guidance and workflows. Code means executable scripts, such as `fill_form.py` or `validate.py`, which Claude runs using bash. Resources are reference materials such as database schemas, API documentation, templates or examples.

His write-ups go in as instructions, the utilities as code, and the schema and template as resources. Claude opens each file only when it is referenced.